Marta manages a contract development shop, and a client's meeting feature needs someone to read the code that sits between the JavaScript and the phone platform's own meeting library. She has to decide which of her engineers can follow it, which depends on the languages involved.

In the Zoom Meeting SDK for React Native, that code is the native module layer, called `RNZoomSDK`. The architecture notes in the partner-built Zoom plugin (anthropics/knowledge-work-plugins repository) say it is written in Objective-C on iOS and in Java on Android.

`RNZoomSDK` is listed below the JS API layer (`@zoom/meetingsdk-react-native`) and the context/hook layer (`ZoomSDKProvider`, `useZoom`), and above Zoom's native SDKs, which are MobileRTC for iOS and ZoomSDK for Android. Marta therefore assigns the iOS side to an engineer who reads Objective-C and the Android side to one who reads Java.